Reversia, a translation platform for Shopify stores, used two Claude models at the time of Anthropic's case study. Claude Sonnet 4.6 was its primary translation model. Claude Haiku 4.5 ran a secondary quality-check pass over all translated content and flagged inconsistencies before publication. The Reversia team also said it planned to upgrade to Opus 4.7.